# Troubleshooting briefing: three Zoom OAuth error codes

The Zoom plugin's zoom-oauth skill (in anthropics/knowledge-work-plugins on GitHub) is a reference for debugging Zoom authentication. Its quick reference names three error codes, each tied to a different mistake.

| Code | Meaning |
|---|---|
| 4709 | Redirect URI mismatch |
| 4711 | Scope mismatch |
| 4735 | Refresh token invalid |

**4709.** The skill ranks "Redirect URI mismatch" as the number-one Zoom OAuth error. The redirect URI is the address the user returns to after authorizing the app, and it has to match exactly. Three differences are easy to overlook: a trailing slash (`/callback` is not `/callback/`), the protocol (`http://` is not `https://`) and the port (`:3000` is not `:3001`).

**4711.** A scope is a permission that an app requests, and 4711 signals a scope mismatch. When reviewing an app's scopes, it helps to know the skill's rule that a scope's level decides who may authorize it. A user-level scope, which has no suffix, can be authorized by any user. A scope ending in `:admin` needs someone with an admin role. A scope ending in `:master` needs the account owner, in multi-account setups.

**4735.** Zoom rotates refresh tokens, according to the skill. Each refresh hands back a new refresh token and makes the previous one invalid. An app that fails to save the new value keeps holding a token that no longer works, and error 4735 follows. The fix is to save the new refresh token after every refresh.